**Writing an internal history of our support assistant. When did Claude first start citing results returned by a custom retrieval tool, and how was that switched on?**

That capability dates to July 3, 2025, when Anthropic introduced search result content blocks in beta. The feature was aimed at RAG (retrieval-augmented generation) applications. From that release, a tool could return search results carrying proper source attribution, and Claude cited those sources in its responses automatically. To enable it during the beta, you sent the beta header `search-results-2025-06-09`. The date inside the header name is earlier than the July 3 launch, so don't use it as the release date in your history. The header requirement ended on August 8, 2025 on the Claude API and Vertex AI.